**I run marketing at a small firm and monthly reporting eats my time. How did Airtree's marketing people use Claude Cowork for that?**

They handed it their exported results. Airtree Partner Jackie Vullinghs told Anthropic that the venture capital firm's marketing team provides Claude Cowork with CSVs of results from its platforms. Those files are used to populate the reporting dashboard and to share a summary of key insights, such as month-over-month comparisons, for the team to discuss. Airtree reported that this saved the marketing team two hours a month on reporting. Vullinghs added that the team spent less time creating reports and more time analyzing insights and exploring how to iterate on and improve its strategy.